Following a checklist borrowed from another team, the developer of a greeting-card verse writer reaches "select the key under **Encryption key**" and finds no such field for his workspace. His Claude Platform organization has legacy zero data retention (Legacy ZDR), and the checklist's authors did not.

Attaching a customer-managed encryption key (CMEK), here an Azure Key Vault key, takes two additional clicks in a Legacy ZDR organization. After choosing the workspace from the dropdown menu at the top of the Claude Console's Data retention page, select **Standard data retention**, which makes **Encryption key** appear. Choose the key and click **Save**, then click **Accept** on the data retention terms.

The usual checkbox confirming you have read the CMEK documentation and the **Confirm** button still apply. The attachment can't be reversed: the key can't be removed or replaced, and Anthropic can't recover the protected data if it is deleted.